Priya runs operations for a design agency and wants to know which Claude Tag settings are really in force in each Slack workspace. She has been merging each workspace's values with the organization's Slack defaults in a spreadsheet.

The Claude API's beta List Slack Workspaces endpoint does that merge when she adds `include_inherited=true`:

```bash
curl "https://api.anthropic.com/v1/organizations/claude_tag/slack_workspaces?include_inherited=true" \
    -H 'anthropic-version: 2026-10-21' \
    -H 'anthropic-beta: experimental-claude-tag-2026-10-21' \
    -H "Authorization: Bearer $ANTHROPIC_API_KEY"
```

Each workspace's `settings` then shows what applies after the Slack defaults are taken into account, and every member of `sources` names the level that supplied a value. If a settings level cannot be read, the request fails with 503 instead of resolving against it. With the parameter `false` or omitted, `settings` contains only what the workspace itself stores.